**Refusals and fallbacks on Claude Opus 5.6**

Refusal planning has two parts in a Messages API migration to Claude Opus 5.6: plan for refusals, and set up a fallback. Both parts apply regardless of starting model, whether that is Claude Opus 5.5, an earlier Opus model, or Claude Sonnet 5 or later. Projects coming from Claude Sonnet 5.5 or Claude Sonnet 5.6 have a related task, which is to replace any Sonnet model that they name as an advisor or a fallback.